One team runs a travel-itinerary product with a Python batch script and a TypeScript web server, both calling the Claude API. They want a shared runbook that names each failure the same way on both sides.

The Python and TypeScript SDKs make that easy, because their per-status exception classes have identical names. Python reaches them as `anthropic.*` and TypeScript as `Anthropic.*`.

| Failure | Class |
|---|---|
| 400 | `BadRequestError` |
| 401 | `AuthenticationError` |
| 403 | `PermissionDeniedError` |
| 404 | `NotFoundError` |
| 422 | `UnprocessableEntityError` |
| 429 | `RateLimitError` |
| >=500 | `InternalServerError` |
| network failure | `APIConnectionError` |

A runbook entry for too many requests therefore points to `anthropic.RateLimitError` in the script and `Anthropic.RateLimitError` on the server. Statuses of 500 and above fall under `InternalServerError`, while a failed connection is an `APIConnectionError`.